**Q: I maintain Claude integrations in a bunch of languages and need two beta features active at once. What's the syntax in each SDK?**

List every beta name in the SDK's beta option. With `feature1` and `feature2` as placeholders for real beta names, the Claude SDK forms are:

| Language | Syntax |
| --- | --- |
| Python | `betas=["feature1", "feature2"]` |
| TypeScript, Ruby | `betas: ["feature1", "feature2"]` |
| PHP | `betas: ['feature1', 'feature2']` |
| C# | `Betas = ["feature1", "feature2"]` |
| Go | `Betas: []anthropic.AnthropicBeta{"feature1", "feature2"}` |
| Java | `.addBeta("feature1").addBeta("feature2")` |
| Rust | `.betas(["feature1", "feature2"])` |

Java chains one `.addBeta()` call per feature, and Go uses a slice of `anthropic.AnthropicBeta`. In every language, the SDK takes these names and sends the `anthropic-beta` header to the Claude API for you.